A marathon-timing company scripted the setup for an agent that cleans race results on its own server. The script creates the environment and immediately tries to launch the worker, but the variable meant to hold the worker's credential was never filled in.

One step sits between those two when a Claude Managed Agents environment is self-hosted (`config.type: "self_hosted"`), and it happens in the Console. The developer opens the page for the new `env_...` environment and generates an environment key there. The key looks like `sk-ant-oat01-...`, and it is set on the worker's host as `ANTHROPIC_ENVIRONMENT_KEY`.

The worker, the process that polls Anthropic's work queue and executes tools, can then start through `EnvironmentWorker.run()` or `ant beta:worker poll`. A Python worker reads the key like this:

```python
environment_key = os.environ["ANTHROPIC_ENVIRONMENT_KEY"]
```

It then authenticates its client with `AsyncAnthropic(auth_token=environment_key)`.